**Q: Which patent claim words does `/claim-chart` watch as likely construction fights?**

The claude-for-legal `/claim-chart` skill lists families of structural-term cognates, meaning related structural nouns common in a field's prior art, for Claude to flag as `structural-term-cognate`:

- Fasteners and anchors: barb, thread, projection, ridge, fin, tooth
- Fluidics and catheters: lumen, channel, bore, passage, conduit
- Mechanical housings: hub, boss, flange, collar, shoulder
- Fasteners and joints: socket, recess, pocket, cavity
- Electrical: contact, terminal, pad, lead
- Optical: lens, reflector, window, aperture
- Structural: wall, member, support, strut, rib
- Surfaces: surface, face, interface

The skill states that this list is not exhaustive.